Given only the location of a cached or mounted skill file, a host application must be able to work out which Model Context Protocol server supplied it. Two servers that both offer `skill://refunds/SKILL.md` must also end up in separate locations. The Skills Extension (SEP-2640, Final status, created 2026-04-23) achieves both by requiring server identity and skill `uri` in every path at which the host materializes skill content.